It's late, and Rafael, on call for a logistics startup, notices a memory-cleanup job that was started by mistake. He has only a terminal open and no wish to write a program. He wonders what JSON payload a stop request needs.

No payload is needed. On the Claude API, the job is a dream, an asynchronous job from the research-preview Dreams API that reorganizes a memory store. It can be canceled with curl and an empty POST body, signaled by `Content-Length: 0`:

```bash
curl https://api.anthropic.com/v1/dreams/$DREAM_ID/cancel \
    -X POST \
    -H 'Content-Length: 0' \
    -H 'anthropic-version: 2026-10-21' \
    -H 'anthropic-beta: dreaming-2026-04-21' \
    -H "Authorization: Bearer $ANTHROPIC_API_KEY"
```

Rafael sets `DREAM_ID` to the dream's `drm_...` ID. The command stops a `pending` or `running` dream, while a `completed` or `failed` one returns a 400 error.